To check a Plugin's installation preference for a Claude Enterprise organization, and whether that preference is marked as inherited, retrieve the Plugin by its ID through the Claude API. A sample Plugin shows the value `auto_install` in `organization_installation_preference` and the boolean `true` in `organization_installation_preference_inherited`. It also carries the value `contained` in a field called `reach`. The call that produces this object is Get Plugin, `GET /v1/organizations/plugins/{plugin_id}`, in the Plugins API.